**Q: I recall that Braven gave Claude to its entire staff and handled the training itself. Is my memory accurate?**

It matches what Braven said in a testimonial on Anthropic's Claude for Nonprofits page. Everyone at Braven has access to Claude, the organization ran its own training, and its IT team built Claude skills that the whole organization now shares. Braven called Claude "a key lever" in its effort to use AI effectively. It also explained its reasoning: it believes the best way to harness AI for good is to use it itself and constantly test and learn what works and what doesn't.